**Could you walk me through the middle of a grades 9–12 English lesson from the `k12-lesson-plan-creation` skill? I'd like to know what students do between the opener and the final check.**

Four phases fill that stretch in Anthropic's skill. In Close Reading, students annotate for a specific analytical lens, with multiple reads for different purposes if the passage is short. Academic Discussion is student-to-student; the teacher probes and does not direct, and a Socratic Seminar references specific passages by line. Craft & Language takes one precision craft move, and students analyze its effect and intent. The Writing Task is a sustained analytical or argumentative response made of arguable claim + textual evidence + analysis, with a counterclaim in argument.